**`401` and `403` in request-headers bootstrap mode**

A `401` or `403` from a bootstrap server in Claude Desktop's request-headers mode makes the app discard the cached output of `bootstrapHeadersHelper`, the executable that prints the headers. The next fetch, at a background check or a relaunch, runs the helper again. On a background check, the app keeps its running configuration and retries at the next check with no prompt. At launch, it also shows a sign-in prompt, which succeeds only if the server implements the device-code grant. A headers-only server should therefore reserve these statuses for a genuinely unusable credential.